**Poptin campaign stats with the Email Campaigns - Automations.app plugin: which skill, and what does it compare?**

Use `analyze-poptin-campaign-performance`, one of the 14 skills in the Email Campaigns - Automations.app plugin on the Claude marketplace. It compares campaign opens, clicks, delivery, bounce and opt-out metrics. The comparison includes link breakdowns and engagement timing, so it goes beyond the overall totals for a campaign. A marketer with two recent Poptin newsletters, for example, could use the skill to set their opens, clicks and opt-outs side by side. Since the plugin is instruction-only, Poptin needs to be connected separately.